A user who connects their personal finance data to Claude may want to know whether the connection could edit a transaction, change a category, or adjust a budget. With Copilot Money's connector, none of those changes is possible at present. Viewing the data is allowed and modifying it is not, which is why Copilot Money describes its connector as "currently read-only."